A developer for a craft-supply warehouse photographs trays of beads under good light and asks Claude, on Google Cloud's Vertex AI, a one-line question about how many there are. Some counts come back wrong, and he starts shopping for a better camera.

The prompt deserves attention first. With Claude's vision capabilities, simple prompts often produce poor results even when the image is clear. The Claude Academy course on Vertex AI shows this with a photo of 12 marbles: asking "How many marbles are in this image?" might return an incorrect count of 13. A sharp photo does not rule out such an error. The remedy is prompt engineering, meaning deliberate design of the instructions: give detailed guidelines and analysis steps, include examples, and break the task into smaller steps. In the course's marble case, a step-by-step counting method produced the correct 12.